**One helper function for all three Claude image sources**

*Writing a Python wrapper that builds the `source` object for Claude image blocks. Same keys for every kind?*

No, the keys depend on the source's `type`. Only `type` appears in all three shapes:

```python
embedded = {"type": "base64", "media_type": "image/png", "data": image_data}
hosted = {"type": "url", "url": image_url}
uploaded = {"type": "file", "file_id": file_id}
```

The base64 form carries the encoded image in the request body, with `data` holding the base64 string and `media_type` naming its format. The URL form refers to an image hosted online. The file form refers to an image previously uploaded to the Files API, using the ID that the upload returned.

Have your wrapper check the platform too: Amazon Bedrock and Claude Models on Google Cloud (Google managed) support neither the URL form nor the file form.